On Claude Models on Google Cloud (Anthropic managed), an engineer who must open the Console and add or change an OpenTelemetry destination, the configuration that routes spans to an observability platform, needs the IAM role `roles/claude.admin`. A colleague whose job is only to read the destination configuration through the API can do so with `roles/claude.user`. IAM decides who can do what with destinations there.